`['openTelemetry' => ['conversationId' => 'conv_42']]` is the array that sets an OpenTelemetry conversation ID on one request made with the Anthropic PHP SDK. It is passed as the `requestOptions` argument, next to `maxTokens`, `messages` and `model` in `$client->messages->create()`. The array has two levels: `openTelemetry` on the outside and `conversationId` inside it.

```php
$message = $client->messages->create(
    maxTokens: 1024,
    messages: [['role' => 'user', 'content' => 'What is a span?']],
    model: 'claude-opus-5-6',
    requestOptions: ['openTelemetry' => ['conversationId' => 'conv_42']],
);
```